To restrict traffic from a sandbox that you host yourself for Claude Managed Agents (beta), write the rules in your firewall. MCP servers fall outside its reach, so they call for a separate review that covers both the ones declared on the agent and the ones your application supplies per session. The environment-level control for sandbox traffic, `limited` networking, is meant for cloud environments, and the firewall takes its place when you self-host.